**Q: Claude sent several browser actions in one turn. Can I put one tab-state block on the last result and be done with it?**

That won't do. When handling a batch of browser use tool (`browser_toolset_20260801`) calls, place the `browser_state` block, your report of open tabs and side effects, on the result of the particular call that was running when the change happened. If the second of four actions opened a tab, the second result reports it.

Tab-management members have a stricter rule. Each successful `new_tab`, `switch_tab`, `close_tab` or `list_tabs` result needs a block of its own, even if a previous result in that turn already described identical state. For those members, that single block is the entire `content` of a successful result.